Four counts and two details about coverage appear at the bottom of an Enterprise Search digest. The counts are for action items, decisions, mentions and doc updates; the coverage line, written as `Across [N] sources · Covering [time range]`, says how many sources and what period the report spans. Ending with this quick summary is the Summary Stats step, the last numbered instruction that Claude is given in the digest skill of Anthropic's Enterprise Search plugin.